A service regresses right after a release, yet nothing in the release's diff seems connected to the problem. When a flag ramp stepped forward during the same period, the flag is the more usual culprit. For that reason the flag change history should be consulted before the deploy takes the blame, and the `deploys` feed and `flags` history should always be read side by side. Anthropic's On-Call Kit includes this rule in its deploy-rollout reference, attributing it to the fictional incidents INC-133 and INC-146.